# Code review: a Claude Code status line script moved to Claude Desktop on 3P

**Submitted change.** A team wants to reuse its Claude Code status line script as the `sessionStatusLine` program for Claude Desktop on third-party (3P) on macOS and Linux. That program prints the line shown above the message box. The relevant part:

```sh
cost=$(sed -n 's/.*"total_cost_usd":\([0-9.]*\).*/\1/p')
[ -n "$cost" ] || cost=0
printf 'Session cost (estimate): $%.2f\n' "$cost"
```

**Comment 1: remove the fallback to 0.** Claude Code's status line always sends `cost`, so the fallback did no harm there. Claude Desktop leaves `cost` out when `inferenceModelPricingEnabled` is off, when the session has no priced estimate yet (before the first turn's cost is recorded, or when only models with no price were used), and when it couldn't read its usage ledger, the local record of estimates. The program shouldn't show $0 in any of those cases.

**Comment 2: check the other fields the script reads.** Claude Code passes many fields. Claude Desktop passes only `session_id`, `model` and `cost`.

**Comment 3: expect different totals.** Claude Desktop's sum can differ from Claude Code's total, for example after `/clear`.

**Suggested version:**

```sh
#!/bin/sh
LC_ALL=C
export LC_ALL
cost=$(sed -n 's/.*"total_cost_usd":\([0-9.]*\).*/\1/p')
[ -n "$cost" ] || exit 0
printf 'Session cost (estimate): $%.2f\n' "$cost"
```

With `cost` present this prints, for example, `Session cost (estimate): $1.24`. With `cost` absent it exits without output. Empty output makes the status line disappear with no error shown to the user, which is also what happens on an exit code other than 0 or a run longer than 10 seconds. The line comes back on the next successful run.